Before an install or upgrade of the MCP tunnel stack in Claude Enterprise, verification traffic goes over 443 TCP to `tuf-repo-cdn.sigstore.dev` and `us-docker.pkg.dev`; cosign is the tool that needs both. During the install or upgrade itself, traffic goes over 443 TCP to either `us-docker.pkg.dev` or a registry mirror you run, and that access is required by Helm, cluster nodes, and Docker.